**Three shell commands open at once: where does each run?**

With three `bash` calls open simultaneously in a self-hosted sandbox, the assignment of each one to a shell is up to the worker. Touching the same files doesn't stop calls from running side by side. Still, a script can't count on parallel execution, since overlap between any two calls is never guaranteed by the API. This is how call concurrency works in Claude Managed Agents sessions with async tools (beta).